**Request to the infrastructure team: interpreter audit ahead of Anthropic Python SDK 1.x**

**What we are asking for.** Please send us the Python version installed in each build image and production image that runs our Claude API workers.

**Why we need it.** The workers use a 0.x release of the Anthropic Python SDK, and we intend to adopt 1.x. That release line sets a new minimum Python version. Anthropic states the minimum on this page, and we will compare your list against it:

```
https://github.com/anthropics/anthropic-sdk-python/blob/main/MIGRATION.md
```

Any image below the minimum needs a newer interpreter before our change ships, and that part would fall to your team.

**Why this isn't a routine dependency bump.** Going from 0.x to 1.x crosses a major version, and breaking changes come with it. Please exclude the SDK from any automatic dependency updates until our code is ready.

**What our team will handle.** The same `MIGRATION.md`, kept on the `main` branch of `anthropics/anthropic-sdk-python`, sets out every breaking change with before and after code. We will search the workers for each "before" pattern and rewrite the matches in the "after" form. The guide also supplies the command that upgrades the package, and we will take the command from there.

**Proposed order.**

1. You report the interpreter versions.
2. You update the images that fall short.
3. We upgrade the package, make the code changes and run our tests.